# Worked example: one developer's estimated Claude Code cost for a day

A team lead wants to know what one developer's Claude Code activity cost on a given day. The answer is in the `model_breakdown` array of that developer's record in the Claude Code Usage Report, returned by the Claude API's beta endpoint `GET /v1/organizations/usage_report/claude_code`.

```json
"model_breakdown": [
  {
    "estimated_cost": {"amount": 186, "currency": "USD"},
    "model": "claude-opus-5-5",
    "tokens": {"cache_creation": 2340, "cache_read": 8790, "input": 45230, "output": 12450}
  },
  {
    "estimated_cost": {"amount": 42, "currency": "USD"},
    "model": "claude-sonnet-5-5",
    "tokens": {"cache_creation": 890, "cache_read": 3420, "input": 23100, "output": 5680}
  }
]
```

**Count the entries.** The array has one entry per model, so a single record can list several. This developer used both `claude-opus-5-5` and `claude-sonnet-5-5`, and each entry has the same three fields: `model`, `estimated_cost` and `tokens`.

**Convert the amounts.** `estimated_cost.amount` is expressed in minor currency units, which are cents when `currency` is `"USD"`. The 186 for `claude-opus-5-5` is therefore $1.86, and the 42 for `claude-sonnet-5-5` is $0.42. Reading them as $186 and $42 would overstate the cost a hundredfold.

**Add them.** 186 plus 42 is 228 cents, so the record's estimated cost is $2.28. The figure is an estimate, as the field name says.

**Look at the tokens.** Each `tokens` object divides a model's usage into four counts: `cache_creation`, `cache_read`, `input` and `output`. Summed over both models, the record shows 68,330 input tokens, 18,130 output tokens, 12,210 cache read tokens and 3,230 cache creation tokens.